**Questions and answers: the playbook in Claude's Commercial Legal plugin**

*What is Commercial Legal?*
It is a plugin in the Claude marketplace on claude.com. It measures contracts against a team's playbook, the set of positions that the team takes on clauses.

*Which contracts does it review?*
Its listing names three kinds: vendor agreements, NDAs (non-disclosure agreements) and SaaS subscriptions.

*Is it meant for teams that buy or teams that sell?*
Either. The playbook used for review can be a sales-side playbook or a purchasing-side playbook.

*How does the plugin learn how a team works?*
Through the cold-start-interview component, which is intended for first use of the plugin. It asks about the user's commercial contracts practice and then writes the team practice profile.

*What happens when the playbook drifts from real practice?*
The playbook-monitor agent handles that case. It keeps watch on the deviation log. Once a clause position has been deviated from enough times to suggest the playbook is out of step with practice, the agent proposes updates to the playbook.

*Does playbook-monitor run on a timer?*
The listing describes it as a data-triggered agent, which means that the pattern of deviations in the log is what prompts its proposals.